Adspirer Ads Agent, an advertising plugin in the Claude marketplace, comes with a built-in best practices skill. The skill guides campaign creation using platform-specific workflows, budget minimums and safety confirmations. Adspirer's listing describes the effect of this guidance as "ensuring you always confirm before spending real money."